A game-master bot for online tabletop sessions assembles its own `messages` array. It deletes old scenes to save room and swaps tools when combat starts. On Claude Fable 5.2, such edits invalidate earlier `thinking` blocks, and sending those blocks back fails the prefix check with a 400 error.

Code that builds `messages` for `claude-fable-5-2` should follow these practices:

- Only append to the history.
- Keep `system` and `tools` frozen for the whole session.
- Change instructions or tools through mid-conversation system messages, on platforms that offer them.
- Shrink context with server-side compaction or context editing instead of cutting turns by hand.

None of this work is needed when something else manages the history. If Claude Code, claude.ai, Claude Managed Agents, or the Claude Agent SDK holds the conversation, nothing changes for the developer.